**Q: I've been assuming that each result in a FHIR search Bundle is wrapped in its own object, with the actual Patient nested inside, rather than being dropped straight into the list. Have I got that right?**

Yes. The search Bundle structure shown in the fhir-developer skill of Anthropic's Claude for Healthcare plugin puts results in an array named `entry`, and each item there is a wrapper with three parts. `fullUrl` gives the URL of the result, `resource` holds the resource itself, and `search` is set to `{"mode": "match"}`. One item looks like this:

```json
{
  "fullUrl": "https://fhir.example.org/Patient/123",
  "resource": { "resourceType": "Patient", "id": "123" },
  "search": { "mode": "match" }
}
```

A client that wants the Patient reads it from the item's `resource` field.